Absent and `null` look identical when you read a documented response field through the Anthropic Python SDK, because each one arrives as Python's `None`. Code that needs to handle them differently cannot rely on the field's value alone. It should look up the field's name in the response's `model_fields_set`: a name found there was returned as null, and a name not found there was never returned.

```python
# response is the result of client.messages.create(...)
if response.stop_sequence is None:
    missing = "stop_sequence" not in response.model_fields_set
    print("missing" if missing else "null")
```